"Follow your plant's lockout procedure before anyone works on a machine. This is not a safety assessment, and a machine this report does not name is not cleared." Claude writes this, after naming each machine recorded as seized, down or under repair, when the compute engine printed no `safety:` lines. Printed lines open the reply and page on each run, verbatim minus the prefix, even after a failed check, with a matching line added for machines seen that way only through a CMMS (maintenance system) connector. The rule comes from Claude for Manufacturing's `morning-plant-pulse` skill.